**I started a Claude Code conversation in one folder and now I'm in a totally different one. Do I have to cd back before I can pick it up by its ID?**

No. A Claude Code session is a saved conversation tied to a project directory, but `claude --resume <session-id>` works from any directory:

```bash
claude --resume <session-id>
```

That covers sessions that began somewhere else as well as sessions you relocated with the `/cd` command. Claude Code searches for the ID in two stages. It first checks the current project directory and that project's git worktrees. After that, it looks through every other project on the same machine. The second stage succeeds only when exactly one other project holds a transcript with messages for that ID, so a duplicated transcript can block the lookup.